**Why origin tags must stay on a risk assessment's citations**

A decisionmaker reading a feature risk assessment has to be able to see which citations need verification ahead of the others. Origin tags provide that ordering, so Claude is instructed to leave them intact, never removing or collapsing them. Priority goes to citations marked `verify`, such as `[model knowledge — verify]` for training-data recall and `[web search — verify]` for web results. The judgment that these carry higher fabrication risk is stated in feature-risk-assessment, a skill in the product-legal plugin of Anthropic's claude-for-legal repository.